Claude makes fewer parallel tool calls when an application answers two tool requests from one assistant turn with two user messages. This schematic Claude API history, with placeholders for content blocks, shows the mistake:

```json
[
  {"role": "assistant", "content": [tool_use_1, tool_use_2]},
  {"role": "user", "content": [tool_result_1]},
  {"role": "user", "content": [tool_result_2]}
]
```

The fix is to merge both replies into `{"role": "user", "content": [tool_result_1, tool_result_2]}`. All `tool_result` blocks, the outputs returned for a turn's `tool_use` requests, belong together in a single user message.